A community college instructor is about to upload his lecture notes to Claude with a one-line request: "create a LaTeX document." What he pictures, though, is something that could sit on a bookstore shelf, and nothing in his sentence says so.

Specific framing is how to avoid default-looking output from Claude. A generic request names only the file type, LaTeX being a typesetting system for mathematical documents. A framed request states the design standard to reach. He can replace his line with either of these:

```
design this like a premium calculus textbook from a major publisher
```

```
match the visual sophistication of Stewart's Calculus
```

The first describes a class of book, and the second points Claude to a particular title as the visual benchmark for his course materials.